**Q: Before I try the tax-season-organizer skill on real books, I'd love to see a finished run. I heard it ships a worked example for each of its two modes. True?**

True. The tax-season-organizer skill in Anthropic's small-business plugin (repository anthropics/knowledge-work-plugins) has two modes, a quarterly estimated tax calculation and year-end 1099 prep, and each has its own worked example. The quarterly one is `reference/examples/quarterly-estimate.md`, and the year-end 1099 one is `reference/examples/year-end-1099.md`.

A third file is useful alongside them: `reference/gotchas.md`, which sets out Good / Bad patterns for common failure modes. All three paths are relative to the skill's folder, `small-business/skills/tax-season-organizer/`.